**Long prompts that vanish when the pane closes**

Tomás administers the Office add-ins for a translation agency whose staff paste very long passages into Claude in Word. To capture more of each request in telemetry, he raised the limit on recorded text. Now, when a translator shuts the side panel mid-task, the long request sometimes never arrives.

The cause is a browser limit that affects the custom OpenTelemetry collector of Claude for M365, a feature for Claude Enterprise organizations and direct-provider deployments. When the task pane closes before a turn ends, the add-in tries to send the turn's open spans, starting with the prompt's span. Browsers restrict requests sent at that moment to 64 KB in total, and a span or log record that does not fit is not sent. A prompt can pass 64 KB by itself once the attribute size cap has been raised, so Tomás should weigh this loss against the higher cap.